**A formatter rewrote a file between my Claude API agent's read and its write, and the agent clobbered the new version. The edit went through bash. How do I prevent a repeat?**

Move file edits into a dedicated `edit` tool and put a staleness check in it. The rule, or invariant, is simple: if the file has changed since Claude last read it, the tool rejects the write.

Bash can't enforce that rule. Your harness (the code that handles Claude's tool calls) sees a bash edit as an opaque command string, the same shape as any other command, so it has no hook for comparing the write against the last read. With a dedicated `edit` tool, the harness receives typed arguments for that specific action, and it can refuse a write that is based on an outdated view of the file.